**Counting each token once from Claude API spans**

Adding up token usage over every OpenTelemetry span in a Claude trace overcounts, because the same request's tokens can be recorded on more than one span. An accurate total filters by span name first and then sums `gen_ai.usage.input_tokens` and `gen_ai.usage.output_tokens`. For spans that come from the Claude API, the filter keeps three names: `anthropic.model_request`, `anthropic.compaction`, and `anthropic.session.outcome_evaluation`.